**Q: So with Anthropic's patching tooling, Claude just fixes the one flagged line and ships it without us?**

No. Anthropic describes the patching workflow, available in Claude Security and as the open-source Patching skill, as broader than one line and as ending in human review. Claude traces each finding to its root cause, then locates sibling call sites, meaning other places in the code that have the same flaw. It writes a minimal diff together with a regression test, and hands both to the team to review. Anthropic's stated reason for offering this is that findings now arrive faster than teams can fix them.